**Why a denied tool call stays blocked after a Claude Code hook approves it**

Suppose Claude Code's settings contain a deny rule covering a certain command, and someone adds a hook that approves that same command. The command remains blocked. Permission rules set the outer limit for hooks that come from a settings file or from the `hooks/hooks.json` file of a plugin, so such a hook has no way to grant more than the rules permit. The value being overruled here is the hook's `"allow"` decision, which doesn't bypass deny rules from settings.